**Update User Profile on Claude Platform on AWS**

Claude Platform on AWS serves Update User Profile, the POST call that changes the record of an entity a platform serves, at the host `aws-external-anthropic.$AWS_REGION.api.aws`. With curl, the request is signed through `--aws-sigv4` and `--user`, and it carries the session token, workspace ID and API version as headers. This example marks an account as suspended:

```bash
curl https://aws-external-anthropic.$AWS_REGION.api.aws/v1/user_profiles/$USER_PROFILE_ID \
    -H 'Content-Type: application/json' \
    -H 'anthropic-version: 2026-10-21' \
    --aws-sigv4 "aws:amz:$AWS_REGION:aws-external-anthropic" \
    --user "$AWS_ACCESS_KEY_ID:$AWS_SECRET_ACCESS_KEY" \
    -H "x-amz-security-token: $AWS_SESSION_TOKEN" \
    -H "anthropic-workspace-id: $ANTHROPIC_AWS_WORKSPACE_ID" \
    -d '{
          "external_user_details": {
            "account_status": "suspended"
          }
        }'
```